**Before I wire `claude://` links into my app, what's the quickest way to try one from the command line? My team is on mixed operating systems.**

Each platform that Claude Desktop supports has a one-line command for opening a deep link. In Terminal on macOS, run:

```
open "claude://claude.ai/new?q=Hello"
```

In Command Prompt on Windows, run the following, keeping the empty pair of quotes:

```
start "" "claude://claude.ai/new?q=Hello"
```

In a terminal on Linux, run:

```
xdg-open "claude://claude.ai/new?q=Hello"
```

If the test works, Claude Desktop opens a new chat with "Hello" prefilled in the prompt field. The app doesn't have to be running beforehand, since the operating system launches it first.